Suppose Claude has replied to a help request and asked a follow-up question. The requester can type the answer in the thread with no @Claude in it, and so can a colleague who is part of the same thread. No repeat tag is required once Claude has responded there. This is how threads work with Claude Tag, Anthropic's product for bringing Claude into a channel such as an IT help channel.